Output from a grant-proposal drafting tool changed tone last week, and a developer wants to compare the current revision of its formatting skill with the previous one. His script only has to read, and he'd like it unable to alter anything.

With Claude Models on Google Cloud (Anthropic managed), the Google Cloud IAM permission `skills.get` authorizes four routes, covering the skill, its versions, one version and that version's content:

```
GET /v1/skills/{skill_id}
GET /v1/skills/{skill_id}/versions
GET /v1/skills/{skill_id}/versions/{version}
GET /v1/skills/{skill_id}/versions/{version}/content
```

Listing one skill's versions thus falls under `skills.get`. The `skills.list` permission authorizes `GET /v1/skills`. Both are held by `roles/claude.admin`, `roles/claude.user` and `roles/claude.viewer`.

He grants the script `roles/claude.viewer` on the Google Cloud project. It can list the versions and fetch the content of two of them, and it holds only `get` and `list` permissions.